A harbor-scheduling assistant has a Go backend, but the only example its team has for checking a client's approval is in Python. They serve Claude to port operators through Amazon Bedrock and need to know which field tells them setup can continue.

The record to inspect is the operator's user profile, which identifies that end customer to Anthropic for Enterprise Frontier Safeguards (EFS). After a platform creates the profile, Anthropic has to approve it. In the Python SDK, the platform retrieves it and reads its programs:

```python
import anthropic

client = anthropic.Anthropic()

profile = client.user_profiles.retrieve(profile_id)

print(profile.programs)
```

Here `profile_id` is the stored ID starting with `uprof_`. Onboarding goes ahead once `programs.efs.status` is `active`. In Go the field is written `Programs.Efs.Status`, and C# spells it the same way. Creating the operator's Bedrock project comes after that check passes.